**Still on Opus 4.8. Must I upgrade to get async tools?**

You can stay, because `claude-opus-4-8` is supported. Async tools on the Claude Messages API, which let you answer a slow call with `status: "running"` and send the outcome later, work with these models:

- Opus: `claude-opus-5-6`, `claude-opus-5-5`, `claude-opus-5`, `claude-opus-4-8`
- Sonnet: `claude-sonnet-5-6`, `claude-sonnet-5-5`, `claude-sonnet-5`
- Haiku: `claude-haiku-5-5`
- Fable: `claude-fable-5-2`, `claude-fable-5-1`, `claude-fable-5`
- Mythos: `claude-mythos-5-2`, `claude-mythos-5-1`, `claude-mythos-5`

The Claude API offers all of them, but the subset varies by platform. Claude Platform on AWS, for example, has no Mythos model for this feature.